Workload Identity Federation is an authentication option for the Claude API, and it is among the options open to programs built on the Anthropic Go SDK, the library that Go applications use to call that API. API key authentication is another option. For that one, the SDK reads the key from the `ANTHROPIC_API_KEY` environment variable by default or accepts it through `option.WithAPIKey`.